A user who runs Claude Code in a wide terminal can cap the width of Claude's ordinary text without squeezing tables or code. Prose is held to the cap, while code blocks and tables still spread across the whole available width. The setting that does this arrived in Claude Code 2.1.282 and is named `maxProseWidth`.